A nonprofit's AI use policy should tell staff whether Claude's feedback buttons are on or off. If they are on, Anthropic's sample wording asks staff not to submit feedback on conversations that contain client or donor details. An Owner on a Team or Enterprise plan makes the choice, after checking the current value, under Organization settings > Data and privacy with the setting called Rate chats.